**Clarifying questions during an agent run**

An agent built on the Python Agent SDK sometimes needs the user to choose between alternatives partway through a task. Claude Code handles this with up to four questions per call (at least one), each offering two to four choices under a very short tag of no more than 12 characters. A boolean decides whether the user may pick more than one choice. The tool is `AskUserQuestion`, and these pieces map to `questions`, `options`, `header` and `multiSelect`, with the question text in `question`.

```python
"questions": [  # 1-4
    {"question": str, "header": str, "options": [...], "multiSelect": bool}
]
```